**A proxy refuses a Claude Code beta header**

Requests from Claude Code to Bedrock, Google Cloud and the Claude apps gateway gained an additional beta header in the December 14, 2026 release, 2.1.347. A proxy in the path may reject it. One fix is to configure the proxy to pass the header along. The other removes every beta header, not just the new one, and uses this setting:

```
CLAUDE_CODE_DISABLE_EXPERIMENTAL_BETAS=1
```